Sometimes a non-streaming Messages call from Go fails without ever being sent to the Claude API. That happens when the Anthropic Go SDK looks at the request's `MaxTokens` value, estimates that generating the response could take more than 10 minutes, and declines to send it. Switching the call from `client.Messages.New()` to `client.Messages.NewStreaming()` is the recommended fix. The error text that identifies this case is `streaming is required for operations that may take longer than 10 minutes`.